**When the developer portal refuses a plugin folder**

If one organization has already submitted a particular repository folder as a plugin bundle, a second organization that tries the same folder is turned away by the developer portal at claude.ai/directory/manage. Anthropic's directory gives the listing to whichever organization submitted that folder first. Since ownership of any directory listing follows the submitting organization, pick the one that should keep it long term before making the submission.